A city council's zoning-research agent calls tool after tool, and its Python code used to ask the client library to condense the conversation once it grew large. That condensing is called compaction, and for `client.beta.messages.tool_runner()` it changed sides in version 1.x of the `anthropic` Python SDK. Client-side compaction and its `compaction_control` argument are gone, and the server does the work.

Two arguments replace the old one. `betas=["compact-2026-01-12"]` opts in to the beta, and `context_management` carries an `edits` list containing a `compact_20260112` edit.

```python
# 0.x
runner = client.beta.messages.tool_runner(..., compaction_control={"enabled": True, "context_token_threshold": 100_000})

# 1.x
runner = client.beta.messages.tool_runner(
    ...,
    betas=["compact-2026-01-12"],
    context_management={"edits": [{"type": "compact_20260112", "trigger": {"type": "input_tokens", "value": 100_000}}]},
)
```

The trigger value cannot be lower than 50,000. Any loop that rebuilds `messages` itself must append the full `message.content`, compaction blocks included.